File references in an Agent Skill are the pointers that send Claude from `SKILL.md`, the Skill's main file, to other bundled files. Two authoring rules apply. References should be one level deep, and every path should use forward slashes, as in `reference/guide.md`, with no Windows-style backslash paths. Claude navigates the Skill directory like a filesystem and reads files on demand, which is why the paths matter.